Nightly restarts are routine on the server behind a plant nursery's garden-advice agent. Its maintainer wants a job that is running at restart time to save what it learned about a customer's soil and to leave no leftover folders.

The sample Python webhook handler for Claude Managed Agents self-hosted workers (beta) handles this by recording each running task in a set and canceling the tasks deliberately:

```python
inflight: set[asyncio.Task[None]] = set()

async def shutdown() -> None:
    for task in inflight:
        task.cancel()
    await asyncio.gather(*inflight, return_exceptions=True)
```

Each delivery's task is registered with `inflight.add(task)` and removed through `task.add_done_callback(inflight.discard)`. Canceling and then awaiting `asyncio.gather()` lets an in-flight work item upload changed memory files and remove its memory store directories before the process exits. Await `shutdown()` from the host's shutdown hook.